Accept, Reject, Edit and Defer are the four choices an attorney gets for each pending playbook update proposal in Anthropic's Commercial Counsel plugin. Claude is told to bring the proposals up singly, each with its full proposal block shown. This instruction is part of the `review-proposals` skill, which lives in the `commercial-legal` plugin of the GitHub repository anthropics/claude-for-legal.